Most replies from a furniture store's support chat, built on the Claude API, arrive promptly, yet some shoppers report waiting far longer. The developer needs a way to say which requests to fix. The `/claude-api latency-optimize` workflow asks "Which requests?" and offers three percentiles, each a position in the ranking of request times:

- **Typical, p50**: the middle request, where half are faster and half slower.
- **Slow, p90**: the slowest 1 in 10.
- **Slowest, p99**: the slowest 1 in 100, which needs many tasks to measure reliably.

The default option is p50, which describes the ordinary shopper's wait. Because the complaints here concern slow outliers, the developer picks p90 to target the slowest tenth, or p99 if the rare worst cases are the concern and enough tasks can be timed. A numeric target can go in the free-text answer.